**`budget` belongs in the session create call**

The `budget` field sets a spend cap on a Claude Managed Agents (beta) session, and the create call is the only place to attach it. An attempt to add a budget to an existing session that has none is rejected with a 400 error. A session created with a budget is flexible afterward: its cap can be changed or removed at any time.